**Questions developers ask about Okta and Workload Identity Federation on the Claude API**

Workload Identity Federation (WIF) lets a workload exchange a JSON Web Token (JWT) from its identity provider for a short-lived Anthropic access token. A federation rule decides which JWTs qualify.

*Where in my container do I find the Okta token?*
It is not there. AWS, Google Cloud and Kubernetes expose a token through a local metadata endpoint or a projected file, but Okta has no such mechanism. Your code calls Okta's token endpoint, receives a JWT, and gives it to the Anthropic SDK as the identity token.

*How often does the SDK run my token function?*
Where the SDK's identity token option accepts a provider, such as `identity_token_provider` in Python, the provider runs each time the Anthropic access token gets close to expiring. Have it return a fresh Okta token on every call. Caching one token indefinitely is the pattern to avoid.

*My exchange returns only `Authentication failed`. How do I learn why?*
That `401` `authentication_error` is opaque. The deny reason appears on the authentication history page of the Claude Console, at `platform.claude.com/keys/workload-identity?tab=history`.

*Can a rule match on something finer than the Okta Client ID?*
Yes. For a service app using `client_credentials`, the `sub` claim is the Client ID, but you can add custom claims in the **Claims** tab of the Okta authorization server. The federation rule then matches them with its `claims` map or with a `condition` written in Common Expression Language (CEL).